**Does RAINN's advocacy work have anything to do with how its engineers build things?**

CTO William Bondurant told Anthropic that it does. RAINN, the Rape, Abuse & Incest National Network, has a policy team that works on legislation like the Take It Down Act. Bondurant said this means the organization understands tech-enabled sexual abuse, abbreviated TESA, "from the legislative side, not just the support side." He said that perspective shapes how RAINN builds: because the organization knows what survivors are up against, it builds its survivor-facing tools accordingly. He tied this to concrete choices, including end-to-end encryption on every channel.